Whether a user brings a single clinical note or a batch, Anthropic's healthcare plugin processes it the same way. First comes a schema, guided by `references/01-define-schema.md`. Next, `workflows/extract-batch.js` gives each note its own isolated worker. Validation follows, combining a check that cited spans match the note with whatever `check` each schema field declares. Last is a report, guided by `references/03-review.md`. This four-step sequence belongs to the clinical-note-extract skill in the anthropics/healthcare repository.